**Q: I'm building a script that downloads Claude skill versions across several clouds. What changes from one platform to the next?**

Host and authentication change, while every URL ends in `/v1/skills/{skill_id}/versions/{version}/content`. Anthropic gives examples of the beta Download Skill Version Content endpoint for four platforms:

- **Claude API**: host `api.anthropic.com`, with the API key as a Bearer token.
- **Claude Platform on AWS**: host `aws-external-anthropic.$AWS_REGION.api.aws`, with AWS SigV4 signing.
- **Google Cloud (Anthropic managed)**: host `claude.googleapis.com`, with a Bearer access token from `gcloud auth application-default print-access-token`.
- **Microsoft Foundry**: host `$ANTHROPIC_FOUNDRY_RESOURCE.services.ai.azure.com`, with an `api-key` header.

Two platforms add a path prefix: Foundry uses `/anthropic`, and Google Cloud uses project and workspace segments ending in `/invoke`. All four examples send `anthropic-version: 2026-10-21`.